**Q: Two test machines running Claude Desktop on third-party (3P): one shows the claude.ai sign-in page, the other a configuration error. Same problem?**

They are different problems. When a device with a profile or a local configuration shows the standard claude.ai sign-in screen instead of the home screen, the app did not read the configuration. Common causes include a missing or misspelled `inferenceProvider` key and a configuration applied while the app was running.

A configuration error means that Claude Desktop on 3P read the configuration but can't use it, for example because a required key for the chosen provider is missing or invalid. For that machine, check **Help → Troubleshooting** or the application log, `main.log`.